**Runbook: switching a Claude API workload to fast mode**

Fast mode is selected on a request with `speed: "fast"`. It is not available on Claude Platform on AWS. Work through these steps before sending production traffic to it.

**Step 1: Check access.** Some models come with a default fast mode rate limit on the usage tiers that qualify, and for those you don't need to request fast mode access. For Claude Opus 5, fast mode is in research preview.

**Step 2: Read the fast mode limit, not the standard one.** Fast requests have rate limits of their own, separate from standard rate limits, and this holds for every model with fast mode. Your values are on the Rate limits page of the Claude Console at `platform.claude.com/spending/rate-limits`.

**Step 3: Add up shared traffic.** On platforms where both models have fast mode, Claude Opus 5.6 and Claude Opus 5.5 use a single fast mode rate limit. If one team runs fast requests on Claude Opus 5.5 and another on Claude Opus 5.6, plan for their combined load.

**Step 4: Shift load gradually.** A ramp limit caps how fast token usage on a model can grow, can apply to any model, and tracks input and output tokens separately. Fast mode has its own ramp limits, distinct from those for standard-speed use of the same model, so heavy standard traffic does not set your fast mode ramp limit.

**Step 5: Watch and react.** Record the `anthropic-fast-*` response headers to follow usage against the fast mode limits. A request that exceeds a fast mode rate limit gets a 429 error with a `retry-after` header; wait that many seconds and then retry.